A subscriber on Pro, Max, Ultra, Team, or Enterprise who wants Claude to repeat a job on a schedule can do so from either of two places: Claude Cowork, or the new Claude experience that merges chat with Cowork. Members of a Team or Enterprise organization should know that their admins decide Cowork access with the admin toggle. The feature these paid plans share is named scheduled tasks.